**Placing a Claude chat artifact inside your own website**

A legacy artifact made in a Claude chat can appear within another site. Publish it first, which is possible on Free, Pro, Max, and Ultra plans. You then need two things: a piece of code to paste into the site, and a comma-separated list of the websites that may embed the artifact. The list goes in the Allowed domains field, and the code comes from clicking "Get embed code."